**Q: Before I write my parser, what does the JSON look like when I retrieve a work item from a self-hosted environment?**

The Claude API's beta Get Work Item endpoint, `GET /v1/environments/{environment_id}/work/{work_id}`, returns a `BetaSelfHostedWork` object. Here is its example 200 response with placeholder values, leaving out lifecycle fields such as `created_at`:

```json
{
  "id": "id",
  "data": {
    "id": "id",
    "type": "session"
  },
  "environment_id": "environment_id",
  "metadata": {
    "foo": "string"
  },
  "secret": "secret",
  "state": "queued",
  "type": "work"
}
```

Note that `id` and `type` occur at two levels. The top-level `type` is `"work"`, while the nested `data` object has its own `id` and a `type` such as `"session"`. `metadata` is an object of key-value pairs, and `"queued"` is one example of `state`. The item's `secret` is included, but this endpoint rejects it as a credential.